**Reaching an MCP server by URL from a Python agent**

A Python program that needs tools from a Model Context Protocol (MCP) server available at an HTTP address, such as the Claude Code documentation server, can get them through the Claude Agent SDK. The program loops over `query()` with `async for`, checks each message with `isinstance(message, ResultMessage)`, and prints `message.result` on success. The URL and the transport type belong in the `mcp_servers` argument of `ClaudeAgentOptions`.

```python
import asyncio
from claude_agent_sdk import query, ClaudeAgentOptions, ResultMessage


async def main():
    options = ClaudeAgentOptions(
        mcp_servers={"claude-code-docs": {"type": "http", "url": "https://code.claude.com/docs/mcp"}},
        allowed_tools=["mcp__claude-code-docs__*"],
    )
    async for message in query(prompt="Explain Claude Code hooks using the docs MCP server", options=options):
        if isinstance(message, ResultMessage) and message.subtype == "success":
            print(message.result)


asyncio.run(main())
```